Anthropic's On-Call Kit (anthropics/oncall-kit) is not an incident-management framework. Severity levels, incident command and stakeholder communications remain the team's existing process. The kit plugs into that process, with its policy file `ONCALL.md` linking to it, and it never runs an incident or talks to stakeholders beyond the Slack channel.